A matching role name alone doesn't get a caller into your Amazon S3 bucket under customer-owned storage in the Enterprise Frontier Safeguards beta. Every IAM role there asks for your external ID plus a source identity from the set permitted for that role. The caller has to be inside Anthropic's AWS organization and use a role in account `804820989669` named with the prefix `anthropic-storage-broker-` (`anthropic-review-broker-` in the case of the `review` role). These conditions make up each role's trust policy.